Which retention rules apply to a Skill's definition and to the execution data produced when Claude runs it? Anthropic's standard data retention policy governs both. The reason is that Agent Skills, the feature that extends Claude with modular packages of instructions and resources, is not eligible for zero data retention (ZDR), so a ZDR arrangement does not reach Skill data.